**Clearing rules in tres-erp-rule-suggestions**

Clearing rules are tag-based ERP rules in tres-erp-rule-suggestions, a TRES Finance plugin skill for crypto accounting. They cover tags such as SWAP and BRIDGE and are symmetric: `income_account` and `expense_account` are both set to the same account. The skill's sample `rules.json`, the file holding approved rules, shows this with account "131" on both sides:

```json
{
  "name": "Clearing",
  "conditions": {
    "tags": ["SWAP", "BRIDGE", "INTERNAL TRANSFER"]
  },
  "accounts": {
    "income_account": "131",
    "expense_account": "131"
  },
  "is_ignore": false
}
```